**The first `terraform apply` on existing Claude Tag settings**

The first `terraform apply` of a Claude Tag resource clears stored settings that the resource's `settings` argument leaves out. This holds for a Slack channel that is already set up and for a Slack workspace. You can't restore the cleared settings, and clearing them can turn Claude on or off. A channel's reply mode is exempt from clearing. Claude Tag resources in Anthropic's Terraform provider use a beta API for Claude Enterprise organizations only.